**Must the Compose stack go down for a backup check?**

*Should I stop my Docker Compose stack before checking a self-hosted Claude Managed Agents backup? And what do I type?*

Leave the stack running. From its Compose directory, one command creates a second database and loads the backup into it:

```bash
docker compose exec -T postgres sh -c 'psql -U "$POSTGRES_USER" -d postgres \
    -c "DROP DATABASE IF EXISTS ${POSTGRES_DB}_restored" -c "CREATE DATABASE ${POSTGRES_DB}_restored"' \
  && age -d -i cma-backup.agekey cma_server-<old-version>.dump.age \
 | docker compose exec -T postgres sh -c 'pg_restore -U "$POSTGRES_USER" -d "${POSTGRES_DB}_restored" --no-owner --exit-on-error'
```

Swap in the paths of your backup key and backup for the two file names. When the load succeeds, you see `DROP DATABASE` and `CREATE DATABASE` with no error after them. Don't start a server on the `_restored` database, because it would run the backup's unfinished turns again.